Swapping in a new Cloud Storage bucket does not make the previous one disposable right away. Anthropic continues to need the previous bucket for data that was already stored, so it stays operational in Google Cloud and the granted access stays in place. The same holds for a Cloud KMS key, and for settings that are removed or turned off rather than replaced. This is the rule for old keys and buckets under Enterprise Frontier Safeguards (EFS), in beta on Google Cloud's Agent Platform.